Claude Opus 5.5 at `low` effort did less work per task than Claude Sonnet 5.5 at its default effort, `high`, in Anthropic's runs on 478 problems of a SWE-bench Pro coding subset. Effort is the Claude Platform setting that trades cost for intelligence on each request. Opus 5.5 at `low` produced a little over half of Sonnet 5.5's output tokens. Its cache reads, meaning prompt tokens served from the prompt cache, came to a little over a third of Sonnet 5.5's.